The change ticket at a shipping-container manufacturer lists four tasks for moving its Claude Enterprise spend export off the legacy usage and cost reports: request a new key, rewrite the paging loop, retune the request throttle, and update headers. The developer wants to know which are real.

Only the last task is needed. When an integration moves to the Usage and Cost Analytics API (`/v1/organizations/analytics/usage` and `/v1/organizations/analytics/cost`), the existing key carries over, the cursor rules for paging carry over, and the organization-level rate limit is the same one.

The API is in beta, so each request gains one header:

```
anthropic-beta: analytics-usage-cost-2026-08-24
```

The `anthropic-version` header is still required. Code that uses the SDK or the `ant` CLI gets both headers sent automatically. Some parameter names and the response shape do differ, so those deserve their own lines on the ticket.